**Three layers for shutting off an agent's access**

An incident response plan should have three shutdown layers mapped before an incident, according to Jason Clinton, Anthropic's Deputy CISO. The narrower two are available on Enterprise plans: per-connector controls turn off write operations for a single integration and leave the rest of the deployment alone, and role-based access control (RBAC) removes access from particular groups while other groups continue. The broadest layer is a single toggle in Organization settings that disables connectors for all users simultaneously, including sessions already active. These layers belong to Claude Cowork, and the toggle is its org-wide off switch.